Nick Davis, Chief Innovation Officer at Mid-Ohio Food Collective, explained in Anthropic's case study why the surplus food reaching food banks is shrinking: "As grocers get better at supply chain management and demand forecasting, some of the supply that used to end up at food banks is captured before it reaches us." In the Food Collective's central and eastern Ohio service area, the drop coincided with changes to SNAP, disruptions to federal and state funding, and a near doubling of people asking for help compared to before the pandemic.